**The setting that allows new API keys also governs tunnel tokens**

The organization setting for allowing new API keys controls MCP tunnel connect tokens and setup tokens in Claude Enterprise too. With it off, claude.ai tells an Owner "Creating tunnel tokens is turned off for this organization". Tokens that already exist work until they expire. Ask your Anthropic account team how to allow new API keys, and do so before a connect token expires.